**What will a 25,000-token prompt cost on `claude-opus-5-6`?**

About $0.10 for the input: 25,000 tokens at $4 per million, or 25,000 × 0.000004. The same arithmetic prices any Claude API prompt ahead of time, provided that the per-token rate matches the model being called; output tokens are not part of the figure. In the Anthropic Python SDK, the token figure comes from the `input_tokens` value that `client.messages.count_tokens(...)` returns.

```python
count_response = client.messages.count_tokens(
    model="claude-opus-5-6", messages=messages, system=system
)
cost = count_response.input_tokens * 0.000004  # $4/1M tokens
```